Before adding setup steps for an interpreter, a database or an everyday shell utility, a Claude Managed Agents (beta) developer can check whether the software is already present. Common language runtimes, databases and command-line tools ship preinstalled in the fresh Linux container that each session receives. These containers are the cloud sandboxes, configured through environments of `type: cloud`.